**`client.leave()` in the web Zoom Video SDK**

`client.leave(end)` takes the user out of a session, and with `true` as its argument it ends the session for all participants, an action limited to the host. The Zoom plugin's Session Join Pattern wraps it in `leaveSession()`, where `end` defaults to `false`. After leaving, the example runs `cleanup()`, which sets the stream to null and carries a note to remove event listeners and clear the UI.

```javascript
async function leaveSession(end = false) {
  try {
    await client.leave(end);
    cleanup();
  } catch (error) {
    console.error('Leave error:', error);
  }
}

function cleanup() {
  stream = null;
  // Remove event listeners, clear UI, etc.
}
```